When a new session continues moving a multi-agent system toward a single agent loop, it needs to know where to resume. The rule in Anthropic's single-agent-loop-kit is to pick up at the first unticked status box, then at the first unticked worklist item. Only two status boxes exist. One is ticked at the end of step 0, once verdicts are agreed with the person. The other is ticked at the end of step 1, once the main eval is agreed and the baseline measured. Both sit under Status in the kit's `PLAN.md` template.